**Do I have to wait for a Claude Managed Agents session to go idle before sending another message? My users like to fire off follow-ups quickly.**

In general you don't need to wait. Events can be sent while the session is `running` (actively working) or `idle` (awaiting input). Messages are queued and processed in order, so a follow-up sent mid-task takes its place in line.

Two exceptions apply. A session waiting on you (`stop_reason: requires_action`) or paused at its budget (`budget_reached`) accepts only settle events, which resolve work already in progress: `user.tool_confirmation`, `user.tool_result`, `user.custom_tool_result` and `user.interrupt`. With async tools, a session that is waiting on you usually takes a `user.message` as well.